"What do you need from us?" asks the network lead at a frozen-seafood importer. A developer there is connecting Claude to warehouse MCP servers with an MCP tunnel in Claude Enterprise, and outbound traffic leaves through the company's web proxy.

The tunnel stack's setup component and tunnel client can both reach Anthropic through an HTTP forward proxy, which is separate from the stack's own proxy, `mcp-proxy`. The developer's part is to ask the network team for the required forward proxy settings. One requirement applies to every forward proxy, whether or not it intercepts TLS: no time limit and no size limit on the connection. A maximum connection duration or a transfer cap doesn't meet that rule.

If the stack is already running, the request has a second item: leave the direct route to Anthropic open until the tunnel client's `doctor` check passes.